It's the evening before launch, and Oluwaseun, a release engineer at a publishing-tools company, wants proof that requests to Claude reach the workspace his code intends. The company is about to offer zero data retention (ZDR) on Covered Models to eligible customers under Legacy ZDR.

Two checks come before any customer traffic. First, on the Data retention page he confirms that the "All other customers" workspace has 30-day retention and that the "Eligible customers" workspace doesn't. Second, he sends a test Covered Model request through both workspaces and reads the `anthropic-workspace-id` response header, which shows which workspace handled the request.

If the test in "Eligible customers" returns a 404 or 400 error, he must not turn on 30-day retention there to clear it.